Joining a Model Context Protocol (MCP) working group or interest group starts with the group's Discord channel, which its charter names. From there, attend the group's call, which is listed on meet.modelcontextprotocol.io, and follow the group's agenda and notes thread. The fastest way in is to offer to take notes, prepare an agenda or facilitate a call.